**Will retrieving a vault show me the secrets inside it?**

*Since Claude Managed Agents vaults hold credentials, I was expecting the GET call to print them out. What fields actually come back?*

The example 200 response for the Claude API's beta Retrieve a Vault endpoint (`GET /v1/vaults/{vault_id}`) describes the vault itself, and no credential values appear in it. It has seven fields: `id`, `archived_at`, `created_at`, `display_name`, `metadata`, `type` and `updated_at`.

```json
{
  "id": "vlt_011CZkZDLs7fYzm1hXNPeRjv",
  "archived_at": null,
  "created_at": "2026-03-15T10:00:00Z",
  "display_name": "Example vault",
  "metadata": {
    "environment": "production"
  },
  "type": "vault",
  "updated_at": "2026-03-15T10:00:00Z"
}
```

That body is a `BetaManagedAgentsVault` object, the API's type for a vault whose credentials agents use during sessions.